`Anthropic::Errors::APIError` is the parent of the errors the Anthropic Ruby SDK raises when it can't connect to the Claude API or when the API answers with a 4xx or 5xx response. For connection failures and timeouts, `Anthropic::Errors::APIConnectionError` and its subclass `APITimeoutError` have a `cause`, which holds the underlying exception and shows why the failure happened.

```ruby
anthropic = Anthropic::Client.new
begin
  anthropic.messages.create(
    max_tokens: 1024,
    messages: [{role: "user", content: "Hello, Claude"}],
    model: :"claude-opus-5-6"
  )
rescue Anthropic::Errors::APIConnectionError => e
  puts(e.cause)
end
```